Reporting to Anthropic, for example with the "thumbs down" button on a Claude response, is not the only option described for Australia. A user may wish to take a matter to the country's online safety regulator. Following the instructions linked in the Claude Help Center article on Digital Industry Standard (DIS Standard) compliance refers the matter to the eSafety Commissioner.